The `srt-sandbox` account, which Anthropic Sandbox Runtime (srt) uses to run sandboxed commands on Windows (alpha), has an isolated profile of its own, and a sandboxed child process inherits it. `%USERPROFILE%`, `%TEMP%` and `HKCU` inside the sandbox belong to that account. The child's environment is fresh, and only two things are overlaid on it: the `PATH` of the broker (the process that begins the launch) and the proxy variables that srt generates.